**A first-turn delay of up to 2 seconds with the MCP wait disabled**

A Claude Agent SDK for TypeScript session can pause for as long as 2 seconds on its first turn although its host turned off the startup wait for MCP servers. Release 0.3.284 made this deliberate for two cases: a connecting server that `allowedTools` names, and one that an `mcp_tool` hook names. For those servers the wait remains in force when the environment variable `CLAUDE_CODE_MCP_STARTUP_WAIT_MS` has the value `0`.